A product owner at a telecom provider is eager to fold the billing subagent into the main agent this week. The baseline results are in, but no eval task follows a request that passes through both the account and billing agents.

Anthropic's single agent loop kit changes its advice in this case. If chains of agents (sets that run together in production) are uncovered by the eval, the check-in at the end of Step 1: Baseline recommends adding tasks for those chains and running them on the unchanged system first, with a token estimate for doing so. The usual failure after a change is a dropped handoff, where the second agent never gets what the first one found, and the eval catches it only on a chain it has a task for. Running the new tasks before any change gives them a baseline row.